Firewall egress rules can stop an MCP tunnel from connecting even when its token is correct. With MCP tunnels on Claude Platform (research preview), the cloudflared component reaches outward from your network to the tunnel edge, and that traffic has to be allowed to leave. The rule to check is outbound TCP/UDP on port 7844 toward the tunnel edge. If the firewall blocks that port, the tunnel doesn't connect; look at the cloudflared logs first when diagnosing it.